Once an Android app has made its request to join or start a Zoom meeting, it has events to handle for "audio/video/chat/share/BO/recording where enabled." After that stage, the app leaves or ends the meeting and carries out release and cleanup, which closes the sequence. These are steps five and six, in-meeting event handling and leave/end, of the Android Lifecycle Workflow for the Zoom Meeting SDK in the partner-built Zoom plugin for Claude, hosted in anthropics/knowledge-work-plugins on GitHub.